**`git clone --local` fails in a Cowork folder**

*`git clone --local` errors out in a folder connected to my Cowork session. `cp -l` too. Why?*

Both commands make hard links, which are extra names for the same file, and hard links can't be made in a folder connected to a Cowork session. Three commands fail there for this reason:

```
ln            # without -s
cp -l
git clone --local
```

The workarounds are simple. Where you would have hard-linked a file, copy it instead. For Git, run the clone without the `--local` flag. Note that the `ln` failure concerns the form without `-s`, which is the form that creates a hard link.